An architecture firm is moving a project's discussion to a new Slack channel. The quick fix looks obvious: edit `channel_id` in the existing Terraform block so Claude follows the team over.

That edit is dangerous. In Anthropic's Terraform provider, the `slack` block of an `anthropic_beta_claude_tag_slack_channel` resource holds Slack's own IDs:

```hcl
slack = {
  workspace_id = "T01ABCD2EFG"
  channel_id   = "C0123456789"
}
```

Pointing it at a different channel is a channel replacement. When the resource's deletion protection is off, the replacement removes the first channel from Claude Tag and deletes that channel's sessions and memory. There is no undo.

The firm should leave `slack` as it is. For the new channel, it looks the channel up with the Claude Tag API (beta, Claude Enterprise organizations only), then adds a resource or imports it.